**Q: How does a Claude Code Stop hook know it already made Claude continue?**

Read the `stop_hook_active` field from the JSON input that Claude Code passes to the hook. When the value is `true`, your hook has already triggered a continuation, so the script should exit with code 0, which lets Claude stop. Put the check ahead of everything else:

```bash
#!/bin/bash
INPUT=$(cat)
if [ "$(echo "$INPUT" | jq -r '.stop_hook_active')" = "true" ]; then
  exit 0  # Allow Claude to stop
fi
# ... rest of your hook logic
```

Without this guard, a hook that keeps blocking runs into the block cap. Claude Code overrides a Stop hook after eight consecutive blocks with no tool call from Claude in between, and the turn ends with a warning.